**How can I tell which value my self-hosted Claude Managed Agents server actually picked up for a setting? I'd like to check the logs, but will they print my secrets?**

The startup log answers the first question. When the server starts, it logs the settings you set along with most defaults, and each entry notes where its value came from. A line looks like this:

```text
server.addr=0.0.0.0:8400 (file)
```

The `(file)` marker shows that this address came from the YAML settings file. That's helpful because an environment variable overrides the file and the file overrides the default.

Secrets are masked in this listing: the server writes `***` in place of a secret's value. Not every default appears, only most of them.